OAuth 2.1 and API keys are the two authentication methods addressed by the mcp-builder skill's best practices reference in Anthropic's anthropics/skills repository. With OAuth 2.1, an MCP server should use certificates from recognized authorities, validate access tokens before processing requests, and accept only tokens specifically intended for that server. With API keys, the server should keep them in environment variables and never in code, validate them on startup, and give clear error messages when authentication fails.